On Monday morning, four unrelated services at an online bookstore all stop being able to trade their identity tokens for Claude API access. The on-call engineer, Sofia, finds that they use different rules but share one identity provider.

A shared provider points to the federation issuer, the record of an OIDC provider that her organization trusts for workload identity federation. In the Claude API (beta), that record is a `BetaFederationIssuer` object, the same object that `POST /v1/organizations/federation_issuers` returns at creation.

Sofia should read its `archived_at` field, which is either null or a date-time. If it is set, all workload identity federation rules referencing that issuer reject token exchange, which would explain four failures at once. The neighboring `archived_by_actor_id` field holds the tagged ID (`user_` or `svac_`) of the actor that archived the issuer, though it can be null.